In the Messages API on Claude Platform, `web_fetch` is turned on by adding it as a tool in the request's `tools` array. Its settings are written on that same tool entry, including `max_uses`, domain lists, `citations` and `max_content_tokens`. The entry below enables the basic version, `web_fetch_20250910`, with a five-use limit and citations:

```json
{
  "tools": [
    {
      "type": "web_fetch_20250910",
      "name": "web_fetch",
      "max_uses": 5,
      "citations": { "enabled": true }
    }
  ]
}
```